An aquarium-supplies chatbot team is sketching a database table for notices about its own cloud bucket failing. The draft has columns `bucket_id`, `checked_at`, `cause` and `workspace`.

Only the first can be filled from the notice. With organization webhooks on the Claude API (beta, header `webhooks-2026-10-07`), a customer-owned storage bucket that fails Anthropic's daily check produces this event:

```json
{
  "type": "event",
  "id": "whe_2b7e9d4c1a6f8035e2d9b6c3a0f51e84",
  "created_at": "2026-12-02T06:41:19.305127Z",
  "data": {
    "type": "external_storage.failed",
    "id": "estrg_01SDCCSbTxrXDpWc1phhtcfK",
    "organization_id": "org_011CZkZBj9RsYd3wNcHvKq6t"
  }
}
```

`data.id`, prefixed `estrg_`, identifies the bucket. Nothing in the payload explains the failure or lists the workspaces that use the bucket. `created_at` doesn't belong in `checked_at` either: it records when Anthropic first tried to send the event, not when the check ran, and it can include fractional seconds. A column such as `first_send_attempt_at` describes it correctly.